`getVideoStatus()` is the Zoom Video SDK call that the Zoom plugin's Windows Canvas API example (in Anthropic's `knowledge-work-plugins` repository) uses to check whether a remote user's video is on. Inside `onUserVideoStatusChanged`, it is reached through `user->GetVideoPipe()` and yields a `ZoomVideoSDKVideoStatus`. When `status.isOn` is true the handler subscribes to the user. Otherwise the video has been turned off, and the handler unsubscribes.

```cpp
ZoomVideoSDKVideoStatus status = user->GetVideoPipe()->getVideoStatus();
if (status.isOn) {
    // NOW it's safe to subscribe
    SubscribeToUser(user);
} else {
    // Video turned off - unsubscribe
    UnsubscribeFromUser(user);
}
```